**Q: We don't think we need transcripts yet. Can Safety Case and Transcript storage stay blank on our EFS workspace, or be emptied later?**

Neither works. An Enterprise Frontier Safeguards (EFS, beta) workspace on Claude Models on Google Cloud (Anthropic managed) has two storage settings: **Sealed Safety Data storage** and **Safety Case and Transcript storage**. If the second has no bucket selected, the Claude Console fails the save. After a bucket is saved there, the setting can't be cleared for as long as the workspace is on EFS.

You don't need a second bucket to fill it. Pick your bucket under **Sealed Safety Data storage**, then pick that very same bucket under **Safety Case and Transcript storage**.